**Give me examples of what gets flagged.**

*Writing an internal note on risk detection for self-hosted Claude Managed Agents. I need categories and concrete behaviors.*

Risk detection is Claude's daily review of your agents' sessions, run on Claude Haiku 5.5. The categories it checks include:

- data exfiltration
- credential misuse
- prompt injection
- sandbox escape

That list isn't exhaustive, so write "including" in your note. For concrete behaviors, Claude flags acts such as using a credential that the agent wasn't given, getting around a denial, and deleting data without asking. Mention too that Claude can be wrong, both by missing risky behavior and by flagging a session by mistake.